An HR business partner at a call center, who is not a lawyer, receives an agency charge from a former employee. He wants help writing the company's reply from the investigation file.

The internal-investigation skill in the employment-legal plugin of Anthropic's claude-for-legal repository places a consequential-action gate, a required check, before such work. It applies to a summary, memo or content intended for an external response: an EEOC, DFEH or state agency charge response, a plaintiff's-counsel demand letter response, a regulator response, or any formal complaint reply. The skill tells Claude to read `## Who's using this` in:

```
~/.claude/plugins/config/claude-for-legal/employment-legal/CLAUDE.md
```

If the Role is Non-lawyer, Claude is to ask whether an attorney has reviewed the response, because replying has legal consequences. The skill tells Claude not to produce an external-response draft past this gate without an explicit yes.